**Why an extension under `specification/stable/` may be on its way out**

Finding a Model Context Protocol extension in `specification/stable/` does not rule out that it is being retired, because the move to `specification/archived/` comes only at removal. Before that, the extension is subject to what SEP-2596 lays down for a core feature: the same requirements, the same minimum window and the same obligations for Tier 1 SDKs. SEP-3392 (Extension Lifecycle, created 2026-09-25) calls this state deprecation, and an Extensions Track SEP is what puts a Stable extension into it.